Shop by Razorpay, a Claude marketplace listing for shopping across Indian merchants, has two tools for product discovery and five for the shopping cart. Product discovery uses `search_products` and `get_product_details`. The cart is handled by `add_to_cart`, `update_cart_item`, `remove_from_cart`, `view_cart` and `clear_cart`. Together these seven account for half of the 14 tools that the listing provides.